**Two duties for a deployed app that sends thinking back**

A record of every failure and a conversation that doesn't stall: a production app on the Claude API needs both when content before a thinking block changes. So log each 400 error of this kind and handle it in code, letting the conversation continue. The error, raised on models with preserved thinking such as `claude-opus-5-5`, says the block is "bound to a different conversation". Some apps don't set the related beta option at all. They should instead watch their traffic for failing thinking that got through to Claude. That option is `prefix_mismatch_behavior`.